# How to Find or Create a Salesforce Contact with crm-autopilot

These steps follow the instructions that the `crm-autopilot` skill, in Anthropic's small-business plugin, gives Claude for matching a person from an email or calendar invite to a Salesforce record.

**1. Search by email address.** `Email` is the search key, and Salesforce email matching is case-insensitive.

**2. Search two objects.** The person may exist as an unconverted `Lead` rather than a `Contact`, so both are searched by email. The Lead side carries the filter `IsConverted = false`. A converted lead's row persists in Salesforce, and without the filter it would match beside the Contact it became.

**3. Resolve ambiguity with the owner.** Show `FirstName`, `LastName` and `Account.Name` so the owner can tell which person is meant.

**4. Keep the `Id`.** A contact's `Id` becomes the `WhoId`, the field naming the person, on any activity logged against that contact.

**5. When creating a contact, write four fields at most.**

- `Email` is always set on creation, as the primary identifier for lookup and dedupe.
- `FirstName` comes from the email signature or calendar invite, if available.
- `LastName` comes from the same places. Salesforce requires it, so when it is unknown, ask the owner before creating the record and do not invent one.
- `AccountId` is set only when the company is unambiguous, meaning an existing Account matches the email domain. Otherwise leave it blank and say so.

**6. Leave the rest untouched.** No other contact field is written. `OwnerId`, `LeadSource` and any custom field are user-managed.